**Collecting an API credential without exposing it to the LLM context**

Client-side logging is one way a secret can leak when it travels through a Model Context Protocol (MCP) client. A server that needs a user's credentials or payment information for an external API can lower that risk, and the risk from other attack vectors, by having the user supply them outside the client. The values then bypass the LLM context, the client and any intermediate MCP servers. The feature for this in the 2026-07-28 MCP specification is URL mode elicitation (`mode: "url"`), which first appeared in version `2025-11-25` and may still change in later revisions.